A developer building a recipe-suggestion service in Python has two pieces of code that should run around every Claude call. One must be the outermost layer: the first to see the request and the last to see the response. She isn't sure how to control that.

SDK middleware in the Anthropic SDK settles it through registration order. A middleware is code that runs before the HTTP client sends a request and after it receives the response, with a call to `call_next(request)` separating the "before" part from the "after" part. Middleware runs in the order you register it, and each one wraps the next. Whichever is registered first runs its "before" code first and its "after" code last, so her outer layer goes at the front of the list.

```python
from anthropic import Anthropic

def outer(request, call_next):
    print("outer before")
    response = call_next(request)
    print("outer after")
    return response

def inner(request, call_next):
    return call_next(request)

client = Anthropic(middleware=[outer, inner])
```